**Reference card: three Python SDK calls for a submitted Message Batch**

The Message Batches API processes groups of Claude API Messages requests asynchronously. After a batch exists, three methods of the Anthropic Python SDK cover finding it, waiting for it and reading it. All snippets share this setup:

```python
import time

import anthropic

client = anthropic.Anthropic()
batch_id = "msgbatch_01HkcTjaV5uDC8jWR4ZsDV8d"
```

**`list` finds batches.** Polling requires the batch's `id`. The creation response supplies it, and listing is the other way to obtain it, because the list endpoint spans all Message Batches in the Workspace. The endpoint is paginated, and the SDK requests additional pages automatically during iteration.

```python
for message_batch in client.messages.batches.list(limit=20):
    print(message_batch)
```

**`retrieve` reports the current state.** Call it repeatedly, stop when `processing_status` equals `"ended"`, and pause between calls. A `time.sleep(60)` gives a check every minute.

```python
while True:
    message_batch = client.messages.batches.retrieve(batch_id)
    if message_batch.processing_status == "ended":
        break
    time.sleep(60)
```

**`results` streams the output.** The results file is read in memory-efficient chunks and handed over one result at a time. Each item has a `custom_id`, the identifier given to the request when the batch was built, and a nested `result` whose `type` selects the handling.

```python
for result in client.messages.batches.results(batch_id):
    outcome = result.result
    match outcome.type:
        case "succeeded":
            print(f"Success! {result.custom_id}")
        case "errored":
            print(f"Error {result.custom_id}")
        case "expired":
            print(f"Request expired {result.custom_id}")
```

Run the third snippet after the second one exits, since results are ready once the batch has ended.